**Q: Do I need to stack several beta flags to change Claude's effort between turns? One for system messages, one for effort, maybe one for caching?**

A single flag covers per-message effort: `mid-conversation-output-config-2026-07-01`. Beta headers are how the platform gives you access to experimental features and new model capabilities ahead of their arrival in the standard API, and this feature requires only that one. In the Python SDK it goes in `betas`:

```python
client = anthropic.Anthropic()

response = client.beta.messages.create(
    model="claude-opus-5-6",
    max_tokens=4096,
    output_config={"effort": "high"},
    messages=[
        {"role": "user", "content": "Outline a launch checklist."},
        {"role": "assistant", "content": "1. Freeze code. 2. Run tests. 3. Deploy."},
        {"role": "system", "content": [], "output_config": {"effort": "low"}},
        {"role": "user", "content": "Shorten it to one line."},
    ],
    betas=["mid-conversation-output-config-2026-07-01"],
)
```

Omitting it produces a 400 error. Amazon Bedrock (`bedrock-runtime`) is the exception on placement: there the value belongs in the request body's `anthropic_beta` array.